**I run our security team. What visibility do we get into agent tasks in unified Claude Enterprise, and where's the architecture written up?**

According to Anthropic, your team gets central visibility into that work and controls over it. The reason it gives is that agentic work in the unified Claude experience, which merges chat and Claude Cowork, runs in one environment that Anthropic manages. For the full architecture, Anthropic points to the security best practices guide on the Anthropic Trust Center, which is the document to read for a review of how the cloud sessions are built.